Ngozi took over a hotel's front-desk team in September and did not write last year's evaluations. The old reviews, goals and job details sit in the company's HR system, and she would rather not copy them over by hand.

The `performance-review` skill in Anthropic's human-resources plugin has instructions for this case, on the condition that an HRIS (human resources information system) connector is connected. The skill refers to that tool by the placeholder `~~HRIS`. When it is connected, the skill tells Claude to pull prior review history and goal tracking data, and to pre-populate employee details and current role information.

Ngozi can then run `/performance-review manager` with a receptionist's name and start from those records. Without the connector the command still works standalone, as all of the plugin's commands do, but she provides the context and details herself.